Dana, a nursing student, received Claude as a present from her uncle some months ago. Before she uses it, she asks a classmate whether a plan that someone else paid for is a trimmed-down version with some features held back.

It isn't. Her present is a Claude gift subscription, and gift subscriptions purchased while they were available include full access to all features of the selected plan. The plan that her uncle selected when he bought the gift decides what Dana gets, and she gets every feature of that plan. She redeems it on the web at claude.ai/gift/redeem and should do so in time, because previously purchased gifts expire 365 days after the purchase date. New gift subscriptions are currently unavailable to purchase.